The `model` object in the worked example of the geometry estimate contract, part of Anthropic's claude-for-manufacturing plugin, has seven keys: `origin`, `document_ref`, `base_model_ref`, `cad_backend`, `generated_at`, `document_integrity` and `model_checks`. The values are sample data for a part built in Fusion from a drawing. Under `model_checks`, the model's bounding box is compared with the drawing's dimensions and its volume with a hand calculation:

```yaml
  model_checks:
    bounding_box: "2.000 x 1.250 x 0.750 in (model) vs 2.000 x 1.250 x 0.750 in (drawing)"
    volume: "1.687 in3 (model) vs 1.688 in3 (hand calc: block 1.875, less bore 0.147, less four corner fillets 0.040)"
```